A restaurant group's operations lead wants to know where Claude will keep its everyday notes about his team, and how long that file will be. The `start` skill in Anthropic's productivity plugin writes them to `CLAUDE.md`, the working memory, at about 50–80 lines. Claude fills it on the first run from everything gathered during setup, using this template:

```markdown
# Memory

## Me
[Name], [Role] on [Team].

## People
| Who | Role |
|---|---|
| **[Nickname]** | [Full Name], [role] |

## Terms
| Term | Meaning |
|---|---|
| [acronym] | [expansion] |

## Projects
| Name | What |
|---|---|
| **[Codename]** | [description] |

## Preferences
- [preferences discovered]
```

People are keyed by nickname, with full name and role beside it. Terms pair an acronym with its expansion, and Projects pair a codename with a description. The file sits in the current working directory.